**Owkin connector setup for individual Claude users**

The Owkin connector links Claude to Pathology Explorer, Owkin's AI agent for H&E pathology slides. An individual Claude user connects it as follows:

1. Navigate to Settings > Connectors.
2. Find "Owkin".
3. Click "Connect".
4. Follow the instructions to enter Owkin credentials and authenticate.